The field `thinking.block_binding` is valid in a Claude Messages API request only when the request also carries `anthropic-beta: thinking-binding-controls-2026-08-01`. It configures preserved thinking, the check that a replayed `thinking` block still matches the system prompt, tools and earlier messages that produced it. Sent without the header, the field today draws a 400 whose message ends in `block_binding: Extra inputs are not permitted`. That error concerns the missing header, and it does not mean that the preserved-thinking check ran.